**`client.beta.sessions.threads.events` (Anthropic Python SDK)**

`client.beta.sessions.threads.events` covers the events of one thread inside a Managed Agents session, as a beta resource of the Anthropic Python SDK. `list(thread_id, *, session_id, **params)` calls GET `/v1/sessions/{session_id}/threads/{thread_id}/events`. `stream(thread_id, *, session_id, **params)` calls GET `/v1/sessions/{session_id}/threads/{thread_id}/stream`, with no `events` segment in the path, and returns `BetaManagedAgentsStreamSessionThreadEvents`. A `send` method exists on the session-level `client.beta.sessions.events` but not here.

```python
# client: Anthropic Python SDK client; params: request parameters
page = client.beta.sessions.threads.events.list(thread_id, session_id=session_id, **params)
stream = client.beta.sessions.threads.events.stream(thread_id, session_id=session_id, **params)
```